A walkthrough of a single RPG Maker map, covering the events placed on it, the exits leading out of it and what takes place at which spot, is something Claude can give through the Living World Kit Lite for RPG Maker plugin by oasis-b. The slash command that produces this tour of one map is `/explain-map`.